**Q: I've always left risks I'm already handling out of exec updates. Does the stakeholder-update skill agree? And what does it say about reporting Yellow?**

It agrees, with one exception. The stakeholder-update skill in Anthropic's Product Management plugin advises including only the risks you want help with, and leaving out risks you are already handling unless executives need to know about them. On the status color (Green, Yellow or Red), the skill says it should reflect your own genuine assessment rather than what you think executives want to hear. Its wording on the middle color is direct: "Yellow is not a failure — it is good risk management."